**Our team is picky about how incident write-ups look. Did Carvana's engineers have to keep reminding Claude Tag of their format?**

On Carvana's retail science team they did not. Anthropic's case study says that team's alert flow runs on a standing prompt and a fixed format for root-cause write-ups. Claude Tag picked the format up once, from a single prompt, and has kept to it since. Alerts arrive already investigated: Claude Tag works out who owns the broken code, tags them, and lays out its analysis in the exact shape the team asked for. Engineers then ask it to open the pull request straight from the analysis, so fixing a bug becomes one more message in the same Slack thread.